Invoicing is a payment option that enterprise customers of the Claude API can arrange. These customers can also set up other payment methods, so they are not limited to the major credit cards accepted for standard accounts. Whichever method is used, Claude API payments are made in USD.